**`items.limits.source.workspace`**

`items.limits.source.workspace` is one of two read-only attributes under `source` in the `anthropic_workspace_rate_limits` data source of the Anthropic Terraform provider; the other is `organization`. Always `workspace`, it indicates that a workspace-level override is stored for the limiter. The limit's `value` is then that override, while `org_limit` gives the organization-level number for reference, or `null` when the organization has no limit configured for that limiter type.

```hcl
data "anthropic_workspace_rate_limits" "team" {
  workspace_id = var.workspace_id
}

output "workspace_marker" {
  value = data.anthropic_workspace_rate_limits.team.items[0].limits[0].source.workspace
}
```